With a quote due by the end of the day, an inside sales coordinator finds that the customer's 3D file will not load, and the one workstation with design software is tied up.

The `rfq-to-quote` skill in the Claude for Manufacturing plugin has two routes for this. They apply when the STEP import of path C1 fails or when Fusion, the plugin's only CAD backend today, is not connected. The skill can read the STEP file as text without CAD, and that reading is labelled unverified. Alternatively, it takes a hand-entered feature list. There is no fallback CAD backend to try instead, so these routes use no CAD at all. The details are in the `rfq-to-quote` reference file `design-step.md`.